# Code review: a repository's `.claude/settings.json` for self-hosted sessions

**Context.** The repository is checked out by Claude Code self-hosted runners (public beta, Team and Enterprise plans), which run cloud sessions on the company's own hosts. The change commits the block below, and also sets `defaultMode` to `auto` and adds an `enabledPlugins` key.

```json
{
  "permissions": {
    "allow": ["Edit", "Write"]
  }
}
```

**Comment 1, blocking: remove the bare file-tool rules.** `"Edit"` and `"Write"` without a path match anywhere, which grants writes across the whole runner host and not just the workspace. `"NotebookEdit"` has the same problem. The runner's write-scope confine guard flags a session that carries such a rule. On runners started with `--confine-repo-settings enforce`, the session isn't spawned at all, instead of being logged and continuing.

**Comment 2: scope the rule.** A committed rule should name the workspace:

```json
{
  "permissions": {
    "allow": ["Edit(/**)"]
  }
}
```

One leading slash means the project root. If a bare rule is really wanted, the place for it is the `settings.json` on the runner host.

**Comment 3: drop `defaultMode` of `auto`.** Auto mode, where a classifier model reviews actions before they run, is honored as a default only from the image-wide or user-level settings file. A checked-out repository can't grant it to itself.

**Comment 4: `enabledPlugins` is conditional.** Outside a project thread, this key and `extraKnownMarketplaces` can come from each repository's `.claude/settings.json`, including in sessions with several repositories. A runner started with `--trust-workspace false` makes Claude Code skip both keys, and skipping `enabledPlugins` requires Claude Code v2.1.323 or later.